A cloud architect at a manufacturing firm has accounts on both Amazon Bedrock and Google Cloud. She wants Claude Code requests to go to one provider and move to the other if needed, without handing each developer keys for both.

Routing in the Claude apps gateway covers this. The gateway is a self-hosted control plane for Claude Code that Anthropic introduced on June 29, 2026. It holds the organization's upstream credential, the one used to reach the model provider, and routes inference to the Claude API, Amazon Bedrock, or Google Cloud.

Failover between providers is optional, so the architect chooses whether to use it. During deployment she points `gateway.yaml` at the upstream credential. Developers sign in through the company's identity provider and receive a short-lived session, while the credential stays with the gateway.